A team that wants a nightly agent to watch for newly added dependencies, for API changes that break callers, or for accumulating TODO debt can adapt the scheduled repository reviewer from the Claude Cookbook, built in Python on the Claude Agent SDK and published August 26, 2026. That reviewer reads a repository on a schedule, read-only, and resumes its earlier session each cycle. The piece to edit for a different focus is the follow-up prompt, the prompt used on the runs that come after the first baseline review.